`read:compliance_activities`, `read:compliance_user_data`, `read:compliance_org_data`, and `delete:compliance_user_data` make up the Compliance API group of scopes for an Enterprise Admin API key. A scope is a permission that the key holds. All four depend on the Compliance API being turned on and do nothing while it is off. This group also marks the limit of what an organization owner in Claude Enterprise may choose: only these four scopes, and only on a key for that owner's own organization.